**Q: I've built analytics agents before, and heavy arithmetic is always the awkward part. Where does the commerce-agents merchant agent send calculations that span a whole series or lots of listings?**

To the `run_analysis` tool, when that tool is present. The `performance-insights` skill in Anthropic's anthropics/commerce-agents repository routes there any question that needs arithmetic over whole series or many listings. It gives three examples: how closely two metrics track each other, a segment's share week by week, and a ranking on a ratio. Once `run_analysis` has returned, the skill tells the merchant agent to quote its findings rather than recompute them.